The seasonal-calendar skill belongs to Seasonal Planner for Etsy, a plugin in the Claude marketplace. It shows which holidays and seasons an Etsy seller should prepare for now and which come next. Its output includes dates for three things: when to start, the holiday itself, and the clean-up week. The skill's description says to use it when a seller asks what season to prepare for.